**Annotated response: reading the `evaluated_at` timestamp**

Here is the top of a response from the Security posture endpoint of Anthropic's Compliance API, `GET /v1/compliance/organizations/{organization_id}/security_posture`, cut down to one control:

```json
{
  "type": "security_posture",
  "organization_id": "91012d09-e48b-438e-a489-1bebfd8fa6f9",
  "evaluated_at": "2027-02-09T09:00:02.417305Z",
  "comments_status": "not_enabled",
  "controls": [
    {
      "id": "sso_enabled",
      "display_name": "Single sign-on (SSO)",
      "section": "identity_access",
      "setting_name": "sso_enabled",
      "status": "passed",
      "rating": "passed",
      "current_value": "On",
      "desired_state": "On",
      "attestation": null
    }
  ]
}
```

*Note 1: one timestamp covers the whole list.* A control is one of the organization's security items, such as single sign-on. The endpoint works out every control when the request arrives, and `evaluated_at` records that moment. Here it was just after 09:00:02 UTC.

*Note 2: the timestamp dates the evaluation, and the inputs can lag behind it.* A change made during the preceding few minutes might be missing. If an administrator switched single sign-on off at 08:59, this response could still say `"current_value": "On"`. When a very recent edit is absent, a short delay is a possible cause, and a later request is the way to look again.

*Note 3: this response exists only where you put it.* The call saves no result. The next request produces a new evaluation with its own `evaluated_at`, and the 09:00 result cannot be fetched from the endpoint afterward.

*Note 4: the read changes little, but it is logged.* It ends no attestation. One `compliance_api_accessed` activity is recorded if the request used a key for the parent organization or a key for a single organization on Claude Enterprise, cleared the key, scope, and version checks, and had no query parameter.